**The `anthropic.<resource>.id` attribute family**

`anthropic.<resource>.id` is a pattern for string attributes on every OpenTelemetry span that the Anthropic SDK emits for a request. The span gets one attribute for each ID in the request's path, plus one for the ID of an object that the method creates. The resource part of the name comes from the path, in the singular, which gives names such as `anthropic.session.id` and `anthropic.session.thread.id`.